Responsibility for following any data use restrictions, and for following the Synapse Terms of Service, stays with the user when Synapse scientific data is searched and explored through Claude. The terms are published at https://www.synapse.org/TrustCenter:TermsOfService. This condition is stated on the Claude marketplace page for the Synapse.org plugin.